Public package managers do not carry Zoom's Meeting SDK or Video SDK for native platforms. Getting either one means signing in to the Zoom Marketplace (marketplace.zoom.us) and downloading it there, unless the package in question is one of the Web npm packages. This sign-in requirement is noted in "Known Limitations & Quirks", a reference file of the Zoom plugin, a partner-built Claude plugin in Anthropic's knowledge-work-plugins GitHub repository.